**Beta testers of our pair-programming tool complain that Claude Fable 5.2 is uncommunicative. I was about to rewrite the whole system prompt. Right first step?**

Look at your client before touching the prompt. Claude Fable 5.2 sometimes writes little user-facing text during long runs of tool calls, and it might make its first call without announcing its plan. However, it returns its between-call updates, which describe what it found and what comes next, as progress-update `thinking` blocks, and those are empty at the default `thinking.display` of `"omitted"`. Confirm that you receive and render them, using `"summarized"` or `"updates"` (beta, `thinking-display-updates-2026-08-18` header). Frequent updates matter most in interactive settings like yours, so if users still see too little afterward, harness or prompt changes come next.